The `memory` tool category in the freeform breakout of Anthropic's Agent SDK workshop (anthropics/agent-sdk-workshop) creates its file, `memory_store.json`, automatically at runtime. A participant who enables `memory` therefore does not have to write that file beforehand. Categories such as `knowledge`, `schedule`, `support` and `ops` behave differently, because they rely on JSON files that the participant drops into the breakout's data directory.